To give developers agentic coding capabilities within the IDE workflows they already knew, JetBrains built its Claude Agent on technology from Anthropic. The technology it chose is the one that also underlies Claude Code. Anthropic offers it as the Claude Agent SDK, and that SDK is what powers the Claude Agent found in JetBrains IDEs such as IntelliJ IDEA and PyCharm.